**Diagnosing a rejected JSON-format request to Claude**

A 400 error on an OpenAI SDK request that asks Claude for formatted output has two places worth checking. First is the format type: `json_object` and `text` are both refused, and only `json_schema` with `strict: true` passes. Second is the schema content. Unless the model is Claude 5.5 or earlier, a keyword from outside JSON Schema, a custom `x-order` for example, causes the rejection. `nullable` is exempt from that rule on strings, numbers, booleans, arrays, and enums. These constraints govern `response_format` in Anthropic's OpenAI SDK compatibility layer.